**We do design QA in Claude Cowork every sprint. Is there a way to keep our design system files attached between reviews?**

Create a project from your working folder. The working folder is the one on your machine that holds the review material, such as production screenshots, PR diffs, the tokens file and the component inventory, and that you gave Claude access to in the Claude desktop app. When you create a project from it, your design system source stays attached. This step is meant for teams that run design QA regularly, so a team that checks for design-system drift each sprint is the right fit for it.